The JSON printed in the logs looks identical to what Anthropic sent, yet a beekeeping-records app answers each Claude Managed Agents notification with a 400. Its Flask route calls `.get_json()`, turns the result back into a string, and submits that string for verification.

Looking identical is not enough. A Managed Agents webhook delivery is HMAC-signed, and the check depends on the exact bytes of the body. When a framework re-serializes the JSON, as happens with Flask `.get_json()` or Express `.json()`, the bytes change and the MAC (the message authentication code) no longer matches.

The fix is to give `client.beta.webhooks.unwrap()` the raw request body. With the Python SDK in Flask, that is `request.get_data(as_text=True)`:

```python
event = client.beta.webhooks.unwrap(
    request.get_data(as_text=True),
    headers=dict(request.headers),
)
```

No separate parsing step is needed, since `unwrap()` returns the parsed event, and the route can read `event.data.type` from it directly.